A new hire at a logistics company launches Claude Code through a startup script he inherited from a teammate. An hour into a useful conversation, he spots a notice saying `Transcript saving is off — CLAUDE_CODE_SKIP_PROMPT_HISTORY is set`. He never set anything like that.

`CLAUDE_CODE_SKIP_PROMPT_HISTORY` is an environment variable that stops Claude Code from writing a transcript or prompt history for a session. It is meant as a deliberate opt-out, but it can also arrive unnoticed through a shell profile, a wrapper script, or a parent process that exported it. The teammate's script is the first place to check.

To fix it, he removes the variable from the shell or script that launches `claude`, then starts a new session. Messages from the current session aren't saved retroactively, so `--resume` will not find the hour he has already spent.